**Yes, I know, we imported from `anthropic._types`. `AsyncTransport` and `ProxiesDict` are what we pulled in, and the Python SDK 1.x has neither. What now?**

Import the equivalents from `httpx2`, the maintained fork of `httpx` that the `anthropic` Python SDK uses as its HTTP layer from 1.x. `anthropic._types.AsyncTransport` becomes `httpx2.AsyncBaseTransport`, and `anthropic._types.ProxiesDict` becomes `httpx2.Proxy`.

The public names went the same way, so check for them too. `anthropic.Transport` is replaced by `httpx2.BaseTransport`, and `anthropic.ProxiesTypes` by `httpx2.Proxy`. Both old proxy names therefore map to a single type. Update the imports and every reference. With 1.x installed, `pyright` or `mypy` flags nearly all of the edits that this upgrade requires, which makes a run a useful cross-check.